**I don't want an AI touching my files yet, I only want to know what Claude Opus 5.6 would break. What do I type?**

Use the `/claude-api` prompt that asks for a report and rules out edits:

```text
/claude-api list what breaks moving to claude-opus-5-6. Don’t edit code.
```

Claude then tells you what would break in the move and leaves your code as it is. When you've read the list and are ready for changes, a second prompt has Claude migrate the existing project:

```text
/claude-api migrate this project to claude-opus-5-6
```

The check is worthwhile because Messages API requests that work on your current model can return a 400 error on Claude Opus 5.6 after a bare ID change.